Knitters using a pattern-help chatbot ask a question, work a few rows, and come back much later. The bot's long system prompt of stitch conventions should be saved again after such a pause without special handling in the app.

The multi-turn prompt caching pattern with explicit breakpoints in the Claude Messages API uses two `cache_control` markers. One moves each turn to the final block of the final message, so the chat is cached incrementally. The other stays on the system message.

```python
response = client.messages.create(
    model="claude-opus-5-6",
    max_tokens=1024,
    system=[{"type": "text", "text": STITCH_GUIDE,
             "cache_control": {"type": "ephemeral"}}],
    messages=history + [{"role": "user", "content": [
        {"type": "text", "text": "How do I decrease here?",
         "cache_control": {"type": "ephemeral"}},
    ]}],
)
```

The fixed marker in this Python SDK call covers the pause: if the system message is evicted after more than 5 minutes without use, the next request adds it back to the cache.